**Did the tool get used this round?**

An eval score answers whether a change to a Claude-powered agent helped, but it does not say whether the feature being tuned was exercised. A wiring probe before the loop does not settle that either, as it proves only that the mechanism is able to work. For per-round evidence, `/claude-api hillclimb` counts how frequently the mechanism fires, such as memory writes, tool calls or artifacts produced. That rate is reported apart from the score, in a column of its own that tracks mechanism engagement.